**Q: Ex Parte connector in Claude: what are the tool names for searching and for individual records?**

Among the Ex Parte connector's tools is `find`, along with a group whose names begin with `get_`. Several are named for the records and profiles that the connector covers in U.S. patent litigation: `get_case`, `get_patent`, `get_party`, `get_attorney`, `get_firm`, `get_judge` and `get_reexam`. Two more have statistics in their names: `get_reexam_statistics` and `get_ptab_institution_statistics`. These are part of a longer tool set. The connector is used with an Ex Parte Enterprise account that has MCP enabled, and record permissions and document availability apply.